For months, a greeting-card verse generator's demo account ran on a user profile that the developers had linked to their own company's Claude organization. After the app left the **Testing** status, the demo began returning 403 `linked_billing_required`, though nobody had changed its code.

The company is one that Anthropic has limited to billing customers, under linked billing in Claude Platform OAuth (beta). It can't pay for Claude API requests itself. A profile linked to the organization that owns the OAuth app is a special case that works only while the app's status is **Testing**. Outside that status, such a request is refused with this code.

To get the demo working, bill a customer's profile instead of the self-linked one. Switching the request to `bill_to: "self"` isn't an option for an organization under this limit.